`status.reason` tells you more than `status.type` once a Safety Case file reads `closed`. A Safety Case file is the JSON investigation request that Anthropic writes to your Case bucket in Enterprise Frontier Safeguards (beta). Interpret the reason as follows:

* When `status.reason.type` is `responded`, Anthropic has received your team's response.
* When `status.reason` is `null`, the file doesn't confirm receipt, although Anthropic may have the response anyway.